**Importing `anthropic_beta_rbac_group_member`**

The `anthropic_beta_rbac_group_member` resource in the public-beta Anthropic Terraform provider supports import. Its import ID has the form `<rbac_group_id>/<user_id>`: the ID of the RBAC (role-based access control) Group comes first, then a slash, then the ID of the User. The `terraform import` command can be used for this, as in the documented example:

```shell
terraform import anthropic_beta_rbac_group_member.example_beta_rbac_group_member '<rbac_group_id>/<user_id>'
```